**When Security posture in claude.ai says it "checks" an automatic control, what is it comparing? And why do some controls seem to have no target?**

The check sets two values side by side. One is the control's current value, `current_value`. The other is its recommended value, `desired_state`. For an automatic control such as `sso_enabled`, that comparison decides the result, unless an attestation is in effect. An attestation is a person's recorded statement of how the organization stands on the control.

An information-only control, for example `allowed_invite_domains`, has no target. With no recommended value to compare against, it cannot pass or fail. Security posture reports it without a rating, and its result is `descriptive`.